An engineer who doesn't want to use `helm install` or Argo CD for a Claude Enterprise MCP tunnel can deploy the chart's rendered manifests directly, provided the install uses the "Your own server certificate" option. The file is `rendered.yaml`, generated earlier with `helm template`. It goes to the cluster through Kustomize or `kubectl apply`, and a rollout status command follows either one:

```bash
kubectl apply -f rendered.yaml
kubectl -n mcp-tunnel rollout status deployment/mcp-tunnel
```